**Q: Which Managed Agents calls are left alone in a limited sandbox when I use my own organization's key?**

In Claude Managed Agents (beta), with a key from the session's organization, the errors for `limited` cloud sandboxes do not affect calls including these:

- reading or archiving agents, sessions, environments or deployments
- deleting sessions or environments
- reading or deleting session resources
- reading, archiving or deleting vaults or vault credentials

Take care with the last group. An archived or deleted credential can't be used again, and creating its replacement from the sandbox can fail with any key.